**Q: What's in the Slurm scripts that a Binder Gauntlet session writes, and how does it know when one has finished?**

In Route B of Anthropic's Binder Gauntlet plugin, each GPU step on Slurm is a short batch script that the Claude Code session writes under `jobs/`. The session submits it with `sbatch --wait`, so the command returns when the step ends. Each script names the partition, `--gres=gpu:<n>`, `--cpus-per-task`, `--mem`, `--time` and whatever account or QoS options your site requires. It activates the tool environment on its first line and writes its log beside itself. The cluster README advises checking the `--gres` spelling and the time format against what your site expects.